Timing matters when a Claude Console key is meant for Safety Cases in the Compliance API: the key needs to be made at a time when the Safety Cases API is available. The same key type also works with the Compliance API's Activity Feed and with the Admin API. It is the Console Admin API key, prefixed `sk-ant-admin01-...`, and the place to create it is the Claude Console's Admin keys page.